**Question:** Go SDK for Anthropic: how do I see the workspaces on a telemetry destination? What comes back?

**Answer:** Call the beta method `client.Beta.Organization.TelemetryDestinations.Workspaces.List`. Its arguments are a context, the destination's ID as a string, and an `anthropic.BetaOrganizationTelemetryDestinationWorkspaceListParams` value.

```go
var params anthropic.BetaOrganizationTelemetryDestinationWorkspaceListParams
page, err := client.Beta.Organization.TelemetryDestinations.Workspaces.List(ctx, destinationID, params)
```

The SDK sends GET /v1/organizations/telemetry_destinations/{destination_id}/workspaces. Alongside the error, you receive a `*pagination.PageCursor[anthropic.BetaTelemetryDestinationWorkspace]`, which is a paginated result whose item type is `anthropic.BetaTelemetryDestinationWorkspace`. The ID you pass is `destinationID`, the organization telemetry destination whose workspaces you want, and not a workspace ID.